**Q: I've already read the diff from `agentpolicy promote`. Adding `--apply` just writes exactly what I saw, so I can commit straight away?**

Not quite. In the openshell-policy quickstart of anthropics/claude-quickstarts, `--apply` works the plan out again and then writes it, so read `git diff` before you commit.

The command `agentpolicy promote --profile <name>` prints the grants that sessions were given and then used. It shows them as a diff of the profile's starting policy, `policy.yaml`, proved inside the ceiling, the signed upper limit on that agent's network access. A person should still read it. The diff changes what every later session of that kind of agent starts with, on the word of the sessions that asked.